**Insight Health, Tennr, and Medallion with Claude Tag**

Insight Health, Tennr, and Medallion are three healthcare organizations that are building human-agent teams, meaning teams in which people and AI agents work together. The product they use for this is Claude Tag. The Claude Resources page features them in a piece titled "How healthcare organizations use Claude Tag," listed under Healthcare & life sciences.